**Q: List APIs usually wrap results in an envelope. So my `ant --transform` expression has to dig through that wrapper first, correct?**

Not by default. On a list command, the Claude API's `ant` CLI runs the `--transform` GJSON path against each item one at a time, and the pagination envelope isn't what the path sees. Write the expression as though you held a single item. For agents, a beta resource:

```bash
ant beta:agents list --transform "{id,name,model}" --format jsonl
```

Each agent becomes one JSON line with just those three fields:

```jsonl
{"id": "agent_011CYixHhtUP...", "name": "Coding Assistant", "model": "claude-opus-5-6"}
```

Your assumption does hold in one case. With `--format raw`, `ant` applies the transform to the envelope instead of the items, and it doesn't auto-paginate.